Priya runs platform engineering at a logistics firm. She has been asked to set up one place where developers sign in and have their Claude requests sent to the company's chosen provider, and she expects to juggle several config files for networking, login and monitoring.

The Claude apps gateway keeps all of that together. A deployment is configured by a single YAML file, conventionally named `gateway.yaml`, which defines everything the gateway does: where it listens, how developers sign in, where inference goes, and which policies and telemetry apply. Priya writes that one file and points the gateway at it:

```
claude gateway --config /path/to/gateway.yaml
```

When a colleague later asks which provider handles requests or who may sign in, both answers are in `gateway.yaml`.